After a Google Ads audit is finished, its results can be converted into an optimization plan that is ordered by priority and ready for review, with evidence, owners and guardrails included. Automations.app provides a skill for this step in its Google Ads Optimizer plugin on the Claude marketplace, and the skill's name is `google-ads-action-plan`.